**Q: Need a curl command for pulling a workspace off a telemetry destination's list. Direct Claude API, not through a cloud provider.**

This removes one workspace from the destination's workspace list on `api.anthropic.com`:

```bash
curl https://api.anthropic.com/v1/organizations/telemetry_destinations/$DESTINATION_ID/workspaces/$WORKSPACE_ID \
    -X DELETE \
    -H 'anthropic-version: 2026-10-21' \
    -H "Authorization: Bearer $ANTHROPIC_API_KEY"
```

Define three variables first. `DESTINATION_ID` holds the `tdst_...` ID, `WORKSPACE_ID` holds the `wrkspc_...` ID, and `ANTHROPIC_API_KEY` holds the key that goes in the `Authorization` header as a bearer token.

A 200 response carries an object whose `type` is `"telemetry_destination_workspace_deleted"`. The outcome depends on the list: the workspace's spans stop flowing to the destination under `include` and begin flowing under `exclude`. Expect 404 for a workspace that isn't listed and 400 for a destination whose `workspaces.type` is `all`.